**Q: My Claude Code `/goal` keeps starting new turns. How do I see why it thinks the work isn't done?**

Look at the transcript. While a goal is active, it shows every verdict returned by the evaluator, which is the model that checks your completion condition after each turn. Press Ctrl+O to see the reason behind a verdict. The most recent reason also appears in the status view, which you open by running the command with no arguments:

```text
/goal
```

That latest reason tells you what Claude is working toward next. It appears in the status once the first evaluation has run.